**`/bug` in the Claude Code VS Code extension**

`/bug` behaves differently inside the Claude Code VS Code extension. In general the command reports a bug or shares a conversation, with a choice of session history and a consent screen. In the extension, it opens the extension's own feedback dialog instead of that flow. This behavior requires Claude Code v2.1.229 or later.